**A contractor in another organization sent me the message ID from a call that cached perfectly. Could I use it as a baseline to see how my Claude request differs?**

No. Cache diagnostics compares Messages API requests only within one organization and workspace. The fingerprint stored for a response, the set of hashes and token-count estimates used for the comparison, is scoped to the organization and workspace where that request ran. Pass an `id` from anywhere else as `diagnostics.previous_message_id`, and `cache_miss_reason` comes back with the type `previous_message_not_found`. This applies to a different workspace inside your own organization too. That result is not evidence that your request changed. To get a real comparison, send both requests from the same workspace, close together in time, each with the `diagnostics` object.